Better final results often come from early investigation, yet the same investigation can show up as extensive context nobody asked for, parallel research threads, larger thinking-token counts, and longer waits. Two remedies exist on the Claude API. One is a lower `effort` setting. The other is an instruction to pick a single approach, see it through, reconsider only when new information directly contradicts the reasoning, and course-correct later if it fails. This heavier upfront exploration, strongest at higher `effort`, is what distinguishes Claude Opus 4.6 from previous models.